SEP-2148 (MCP Contributor Ladder, created 2026-01-15) sets minimum timelines that Model Context Protocol contributors meet before they are eligible for advancement, and it also governs exceptions to them. An exception to a minimum requires explicit approval from the Core Maintainers, the senior role the ladder leads up to, together with a documented rationale for the decision.